# How client credentials returned to MCP authorization

The Model Context Protocol (MCP) has an authorization specification built on OAuth. SEP-1046, titled "Support OAuth client credentials flow in authorization", is a Standards Track proposal that addressed one gap in it. Darin McAdams created the proposal on 2025-07-23, and it has since reached Final status.

The gap had a history. The first version of the MCP authorization specification mentioned the OAuth client credentials flow, but subsequent revisions removed it. When SEP-1046 was written, the specification therefore said nothing about machine-to-machine scenarios, meaning cases in which one program connects to another and no end user is around to complete an interactive authorization.

SEP-1046 recommended amending the specification to list the client credentials flow as allowed, so that these unattended connections would have a defined path. It also asked for two changes aimed at implementers. The overview of the specification was to describe the different authorization flows and explain when each one applies. The text was also to answer a common question by stating that the specification sets baseline requirements and that implementers may support authorization scenarios beyond the ones it defines.

Final status affects how SEP-1046 should be read. It is preserved as a historical record of the design as accepted, and changes made to the protocol after finalization do not appear in it. A developer who wants the reasoning behind machine-to-machine authorization in MCP can learn it from SEP-1046, but the authoritative requirements are in the current MCP specification and its changelog.